Web pages come both as static HTML and as content rendered by JavaScript, and a scraping tool may meet either kind. One plugin for Claude Code states in its marketplace listing that it supports the two kinds via the Zyte API when analyzing the pages a user wants to scrape. That plugin is Zyte Web Data, whose listing puts target page analysis first in its account of the full scraping lifecycle.